`message.model` and `to.model` are the two values an app needs for naming the model behind a streamed Claude API response under server-side fallback, the beta that retries refused requests on another model in the same call. The first comes from the `message_start` event and initializes a variable. The second comes from a `fallback` content block, the marker of a handover, and overwrites the variable every time such a block starts. In the Python SDK:

```python
model = None
for event in stream:
    match event.type:
        case "message_start":
            model = event.message.model
        case "content_block_start":
            block = event.content_block
            if block.type == "fallback":
                model = block.to.model
```

If the stop reason is `refusal`, no model answered.